A look-back of 28 days applies at one point in the life of risk detection, the session review feature of self-hosted Claude Managed Agents. That point is the first check. Existing agent sessions from the preceding 28 days make up its workload, and each review it performs is a Claude Haiku 5.5 call billed by your server's inference provider. Keep this window in mind when estimating what the initial run will cost.